**Making a User a workspace admin from the command line**

Giving someone the admin role in a Workspace takes one curl command against the Claude API. The Workspace ID and User ID go in the URL, the API key goes in a bearer header, and the JSON body names the role:

```bash
curl https://api.anthropic.com/v1/organizations/workspaces/$WORKSPACE_ID/members/$USER_ID -H 'Content-Type: application/json' -H 'anthropic-version: 2026-10-21' -H "Authorization: Bearer $ANTHROPIC_API_KEY" -d '{"workspace_role": "workspace_admin"}'
```

This POST request calls the beta endpoint named Update Workspace Member.